**How to build on existing documentation with Claude Code: the Figma plugin example**

Anthropic growth marketer Austin Lau built a Figma plugin for ad creative variations without writing code. The route he took, described in Anthropic's article of January 26, 2026, can be laid out as steps.

1. **Look past copywriting.** In Lau's view, most marketers probably see AI as a way to streamline things like writing copy or brainstorming, and "haven't really thought through what are the actual areas that they can truly embed tools like Claude into their workflow." His own target was the repeated copying and pasting of headlines into Figma frames.
2. **Point the tool at resources that exist.** Lau directed Claude Code to the existing Figma API docs.
3. **Let it research and prototype.** Claude used the documentation to do its own research, then built a prototype for Lau to try out.
4. **Accept a rough first version.** That prototype barely worked. It still proved the concept Lau had in mind, and a functional product eventually followed.

Lau says that a few years earlier an idea like this workflow would probably have needed a team of engineers in support, whereas a tool like Claude Code now lets him build it as a non-technical marketer. He describes the gap between "I wish this existed" and "I can actually build this myself" as "much smaller than people realize."

He also thinks this is changing the job itself. "I think growth marketing is going the way of almost like a product manager," Lau says. "We're not only able to execute on campaigns, we're able to actually build products in order to help us achieve our targets."